**Reacting to directory changes in a session**

Environment variables that differ by directory can be reloaded each time the session's working directory changes; in the Claude Agent SDK, the hook event that runs your callback then is `CwdChanged`. A repository that joins mid-session can have its dependencies installed when its working directory is added, and the event for that is `DirectoryAdded`. Each of these is available in TypeScript only, with no support in the Python SDK.